Wanting to learn who ran a particular Claude for Excel session, a site reliability engineer copies its session value from the telemetry and searches the gateway logs for it, then the identity provider's logs. Both searches return nothing.

No search like that will match. When Claude for M365 sends spans to a custom OpenTelemetry collector, `session.id` groups the turns of one session. The add-in does not send `session.id` to the organization's model provider, gateway, bootstrap endpoint, or identity provider, so logs from those services cannot be joined to spans on it.

When users sign in with neither a Claude account nor a Claude for Government sign-in, and spans therefore name nobody, the usable link is `request_id` on a completed `agent.stream` span. It matches the message `id` in gateway or cloud provider logs, if those logs record that `id` and identify each user.